**Comparison: three controls on an invoice-chase reminder**

In Anthropic's Small Business plugin, the invoice-chase skill has Claude prepare payment reminders for a business owner's customers. Two controls shape the text of each reminder, and a third governs whether it is sent.

| Control | Question it settles | Basis |
|---|---|---|
| `tone-matching.md` | How firm is the message? | The customer's payment history |
| Shared voice profile | How does the message sound? | The owner, under whose name it goes out |
| Approval gate | Is the message sent? | The owner's explicit approval, one batch at a time |

The skill describes the first two as separate things and says both matter. Getting the firmness right through `tone-matching.md` does not settle the sound, which is the voice profile's job. The skill spells out the cost of neglecting the voice: "A correctly firm reminder that doesn't sound like the owner still gets rewritten by hand, which is the outcome the skill exists to prevent."

The approval gate differs in kind, because it acts on sending and not on wording. The reference file `v2_sources.md`, which extends the skill to additional accounts-receivable sources (the ledgers and payment processors that record what customers owe), lists the gate among the things that do not change. Claude is told that nothing sends without explicit approval and that batches are approved one at a time. A reminder that is suitably firm and sounds like the owner therefore still waits for the owner's go-ahead on its batch.